Devon, a systems integrator, is automating the backup rules his client uses for directing calls. His script has to view all the rules, inspect one, create new ones, change them and remove them.

In Zoom Phone these are directory backup routing rules, and the Zoom plugin for Claude lists their granular OAuth scopes, the permission strings tied to each endpoint, in `granular-scopes.md`. The Routing Rules group has five scopes, each listed only with an `:admin` or `:master` suffix. Using `:master`, they are, in the order list, get, add, update, delete:

```
phone:read:list_routing_rules:master
phone:read:routing_rule:master
phone:write:routing_rule:master
phone:update:routing_rule:master
phone:delete:routing_rule:master
```

The same five also appear ending in `:admin`. Since listing all rules and getting a single rule have different read scopes, Devon includes both `list_routing_rules` and `routing_rule` for reading.